# Flag, Don't Fix: Anomaly Checks in the payroll-prep Skill

Anthropic's Small Business plugin, kept in the GitHub repository anthropics/knowledge-work-plugins, includes a skill called payroll-prep. Its reference file `anomaly_rules.md` sets out each payroll check, the condition that triggers it and the wording to use. The checks share one outcome: each raises a flag, meaning a question put to the business owner. "None of them fix anything," the file says.

The reasoning is built around the missed clock-out. Such a shift has exactly one right answer, and the employee and the owner hold it. A system that enters 5:00 PM because that is the usual time creates a paycheck that looks normal and is wrong, and the report's clean 8-hour day means nobody notices. In the rules' accounting, a flag takes ten seconds of the owner's time. A guess takes away someone's correct pay and loses the owner the crew's trust in the whole system.

Four checks apply this principle to punches, the clock-in and clock-out records on a timesheet. A clock-in without a clock-out always fires, and that shift's hours count as unknown. A clock-out without a clock-in gets the same treatment. A zero-length shift, with in and out a few minutes apart, is usually a double-tap, yet the owner is still asked. Two entries that overlap for one person are never merged.

One hours check extends this protection to a business's first run. Any single shift longer than 12 hours is flagged even with nothing on file. According to the rules, the other hours checks depend on a baseline, a schedule or a stated policy and stay silent on a first run, so without the 12-hour rule a 19-hour shift caused by a forgotten clock-out would pass into a paycheck.